A purchasing agent is shopping a casting to three new foundries. To speed things up, he considers attaching last quarter's order details and the price he hopes to hit.

The Claude for Manufacturing plugin's outbound document check rejects a sendable block containing either. Read alone before sending, the block must not hold:

- any customer's name other than the addressee's, or, in a supplier package, any other supplier's name
- any unit price, PO number or total taken from the plant's purchase-order history
- a target price, in a supplier package

The plugin gives its reason for the purchase-history item: what the plant pays its current supplier is the one number a competing supplier most wants. So the agent's old order details, his target price and the list of rival foundries all stay outside the `=== SUPPLIER RFQ PACKAGE — SENDABLE ===` block.